**Q: Session events from sandbox code: allowed or not? And does hosting our worker in there matter?**

They are not allowed from a `limited` cloud sandbox in Claude Managed Agents (beta). Sending session events fails with 400 when the key comes from the session's organization, and with 400 or 403 when it comes from another organization. The errors roll out in stages from December 14, 2026.

The worker's location does matter. A self-hosted worker sends its tool results as session events, so one that runs inside a `limited` cloud sandbox has those calls rejected under the same rule, even though it uses worker credentials. If your worker still delivers results from there, move the calls out anyway.